# Worked example: auditing a fleet after a Claude Desktop on 3P update

Priya administers Claude Desktop on 3P (third-party inference) with the Claude API as provider and Claude Console sign-in. Her users first signed in on a version older than 3.1623.0, and the fleet now runs 20.24353.0. She has two findings to explain.

**Finding 1: personal API keys are still in use.**
Those keys date from the original sign-ins, because versions before 3.1623.0 created a personal key in the Console organization. The app doesn't delete them, and an updated device holds on to its key. Priya can end that by revoking the keys in Claude Console or by setting `enforceConsoleSignInOrgList` to `true`; a user signing out has the same effect on that device. She revokes them. When users next sign in, no key is created. The app keeps the new sign-in encrypted on the device, renews it as needed, and asks for another sign-in about a month later.

**Finding 2: Claude tab work is missing from Claude Code metrics.**
Her organization's Claude Code server-managed settings set `DISABLE_TELEMETRY` to `1` in `env`. Code sessions ask Anthropic for the server-managed settings of the organization that owns the credential. In 20.24353.0 or later, starting a task or chat in the Claude tab can prompt the same request. After the app has the settings, new tasks and chats follow some `env` variables that reduce Claude Code's telemetry to Anthropic, so Claude Console's Claude Code metrics omit them.

Priya also notes a limit for her team: the hooks and permission rules in those same settings have no effect on tasks and chats.